A ceramic tile maker's developer set up a mail filter to catch anything from Anthropic, then stopped thinking about the application that the vendor of its Claude-based order-entry assistant had requested. She assumes the inbox will tell her everything.

The inbox covers only part of it. For an Enterprise Frontier Safeguards application (the program is in beta), Anthropic sends the decision by email. While the review runs, the place to look is the application's page in the Verification Portal, Anthropic's site for applying to programs. That page shows when to expect a decision, and it lists anything the applicant needs to answer or try again. Since review can take several weeks, she keeps the filter for the decision and also visits the page for the expected timing and any open items. Once the email arrives, the status on the page determines the next step.